Waiting for an organization to review your Claude plugin doesn't lock it. On Team and Enterprise plans where review is required, your copy remains usable and editable, and you can pull the submission back if you change your mind. Approval is announced to you by email. To see where things stand before then, check the status shown on the plugin, which reads pending, changes requested (along with a note from the reviewer), or published.